`.claude/hillclimb/<flow>/` organizes an eval hill-climbing loop, the multi-round improvement of a Claude-powered app against a fixed eval, into three files and a set of folders:

```
.claude/hillclimb/<flow>/
  _state.json
  metrics.md
  narrative.md
  trajectory/
  baseline/
  v1/
  v2/
```

Each round adds its own folder, continuing the `v1/`, `v2/` sequence. Because the loop runs for multiple rounds and possibly across multiple sessions, this state lives on disk, where it survives interruption and lets the user see the history.